Some jobs call for an exchange in which an agent reads a helper's findings and then sends that same helper another message. Other jobs call for a set of specialist agents, named by the developer in a list, that bring their own system prompts and tools. Either need points to the same choice within the multiagent orchestration beta of Claude Managed Agents: delegating to subagents, where the session's agent hands out the tasks itself.